**Logging input and output token counts per request, Anthropic Python SDK. Do I have to estimate from string length?**

No estimate is needed, because each response reports its own numbers. The message returned by `client.messages.create()` has a `usage` property holding the exact token usage of that request:

```python
from anthropic import Anthropic

client = Anthropic()

message = client.messages.create(
    max_tokens=1024,
    messages=[{"role": "user", "content": "Name three sorting algorithms."}],
    model="claude-opus-5-6",
)
print(message.usage)
```

The printed value has the form `Usage(input_tokens=25, output_tokens=13)`, with one count for the input and one for the output. Those two figures only illustrate the format, and your request will show its own. Write `message.usage` to your log after each Claude API call completes and you have the real counts.